Over lunch, a product counsel hears about a new rule from an agency and wonders why his monitoring tool never mentioned it. If he uses the Regulatory Counsel plugin from Anthropic's claude-for-legal repository, the first thing to check is whether that agency is on his watchlist.

The watchlist is the list of regulators gathered in Part 1 of `/regulatory-legal:cold-start-interview`, a step that takes 2-3 minutes. It feeds `/regulatory-legal:reg-feed-watcher` and the `reg-change-monitor` agent, and the feed only pulls from regulators on the list. Anything not on it is invisible to the plugin until the user pastes it in.

To bring in the rule he heard about, he pastes it via:

```
/regulatory-legal:policy-diff
```

The interview also asks whether there are regulators the user is not watching but maybe should be, which is a chance to catch such an omission during setup.